`expires_in` appears next to `request_uri` in the response to a successful pushed authorization request, the back-end call that hands sign-in values to `auth.claude.com` in Sign in with Claude (beta). Its value of 600 means that the `request_uri` is valid for 600 seconds. The status code is HTTP 201, and the JSON body looks like this:

```json
{
  "request_uri": "urn:ietf:params:oauth:request_uri:EXAMPLE",
  "expires_in": 600
}
```